**Review of a draft onboarding note for Claude's Google Workspace connectors**

A teammate drafted tips for using Claude with Gmail, Google Calendar, Google Drive, and Google Docs. Four lines need correction.

> "Attach as many Drive files to a chat as you like."

Multiple files are allowed, but they must fit within the conversation's context window. The note should also give the steps: click the plus sign, select "Add from Google Drive," then search recently accessed documents or paste a URL.

> "Re-add a Google Doc whenever someone edits it."

This step is unnecessary. Google Docs added to chats and projects sync directly from Google Drive, so Claude is working from the latest version.

> "Auto mode stops anything dangerous."

The claim is too strong. In Auto mode, connector actions such as forwarding an email or trashing a file can run without a prompt unless an automated check flags them as risky or the organization requires approval. That check can miss risky actions. Suggested replacement: "To approve actions yourself, use Manual."

> "The live-editing pane opens in any browser."

The pane, which shows a Google Docs, Sheets, or Slides file beside the chat, works in two setups: Claude on the web in Chrome, and Claude Desktop with the built-in browser turned on. The note should explain the file card as well. Claude shows one in the chat for each file it creates or edits. Selecting the card opens the pane, and "Open in Google" on the card opens the file in the regular browser when the pane isn't available.